`computer_use/tools/` is the directory of the computer-use-best-practices quickstart (anthropics/claude-quickstarts) that holds its tool definitions. Every computer-use and browser-use tool that the model sees is fully specified there. A developer who opens it can read the exact name, description and JSON schema that go into the API call. The README lists this feature as "Explicitly defined tools".